`/cancel-ralph` is the command that cancels a running session of Ralph Loop, the Claude plugin marketplace plugin that runs Claude in a loop on the same prompt. It can be used at any time:

```
/cancel-ralph
```

Left alone, a loop started with `/ralph-loop` continues until Claude outputs the completion promise (the text set with `--completion-promise`) or reaches the iteration limit (set with `--max-iterations`). The cancel command lets the user end the session without waiting for either.